A prompt of 350k tokens overflows some Claude models on Amazon Bedrock (`bedrock-runtime`) and fits in others. It is too long for Claude Opus 4.5, Claude Opus 4.1, Claude Sonnet 4.5, or Claude Haiku 4.5, all of which stop at 200k tokens. Claude 4.6 and later models have room for it, because their context window on this endpoint is 1M tokens.